A freelance developer named Tomás has inherited a client's inventory app and its Couchbase database. He needs to learn what is stored there, pull some numbers, speed up a few screens and plan a restructuring, and generic advice that ignores the actual data will not help him much.

The Couchbase plugin in the Claude marketplace addresses this range of work. According to its listing, the plugin lets users "Connect to a live Couchbase cluster, explore data, write and run SQL++ queries, optimize queries and GSI indexes, and design data models." SQL++ is the language of Couchbase queries, and GSI indexes are the indexes the plugin helps optimize.

The listing says this work is "grounded in your real cluster via the Couchbase MCP server," the component that links the plugin to the database. Tomás would add the plugin, connect it to the client's cluster, and work from its real contents.